Is paying for an advisor call near the start of a coding task worthwhile when Claude Haiku 4.5 does the work? Anthropic says it reliably is. On an internal coding benchmark, steering Haiku toward such consults raised pass rates about 7.5 percentage points above the built-in default. The steering came from a close variant of the Haiku coding block, an alternative system prompt for the Claude API's advisor tool (beta). Agents that spend much of their time on lookup lose accuracy with it.